**Q: Starting a CLAUDE.md from scratch. What belongs under Commands, Architecture, Key Files and Code Style?**

The claude-md-improver skill, from the CLAUDE.md Management plugin in Anthropic's claude-plugins-official repository, gives each of these recommended CLAUDE.md sections a short scope:

- **Commands** covers build, test, dev and lint.
- **Architecture** covers the directory structure.
- **Key Files** covers entry points and config.
- **Code Style** covers project conventions.

These are four of the eight sections that the skill recommends for CLAUDE.md, the file that gives Claude Code its project context. The other four are Environment, Testing, Gotchas and Workflow. The skill says to use only the ones that are relevant.